The README of anthropics/claude-code-playground, a GitHub repository of Claude Code setups, skills and demos from Anthropic's DevRel team, tells readers how much authority to give its contents. "Nothing here is best-practice canon," it says. The material should be treated as "here is what we did", not "here is what you should do".